A request allowed by an agent proxy rule does not always go to the host it names, because the rule can send it to a configured destination instead. Agent proxy rules govern a session's outbound requests, and the Claude Compliance API (`GET /v1/compliance/activities`) records each new one as `ccr_agent_proxy_rule_created`. In that activity, the substitute destination is identified by an ID like "apd_01HX..." in `route_to_destination_id`. An unset value tells you that the rule performs no rerouting.